A product manager for a recipe-book digitizing app has agreed with her developers that oversized uploads should be rejected before they reach Claude. The developers already measure each request with token counting, the Claude API's `client.messages.count_tokens()` call in Python, but the cutoff in the code is a round number somebody made up in a meeting. She wants a reasoned one.

The models overview page gives the two numbers she needs for each model. The first is the context window, the most tokens the model can take in one request, including Claude's answer. Her limit has to stay below it with room for that answer. The second is the price for each million input tokens, which tells her what the input of a request at the limit would cost. With Claude Opus 5.5, for example, a 200,000-token limit keeps input at about a fifth of that price or less.